**Does faster output from Claude Fable 5.2 lower quality?**

Quality does not change when Claude Fable 5.2 produces output at the higher speed, Anthropic says. The company's reasoning is that the model itself stays the same and the setup is what becomes faster. This claim concerns Fast mode, the option announced for Fable 5.2 on November 9, 2026, which speeds up output by as much as 2.5 times.